**Three wrong assumptions about on-demand compaction, corrected**

With on-demand compaction, an application sends `"compaction": {"type": "summarize"}` on a Messages API request, and Claude responds with a `compaction` block, a signed summary that then stands in for the earlier messages. Developers adopting it on Google Cloud or Microsoft Foundry can go wrong in these ways.

**"The parameter is enough."** The feature is still in beta. On Claude Platform, experimental features and new model capabilities are reached through beta headers until they become part of the standard API, and on-demand compaction is enabled that way, by `compact-2026-09-04`.

**"Several beta headers must be combined, but only once."** Both halves are mistaken. Just one header, `compact-2026-09-04`, is listed as required for the feature. It is not a one-time step, however: after the summary comes back, every request that carries the signed block needs the header as well.

**"No model supports it across both clouds, so each deployment needs a different model."** Seven models are listed on all four offerings, namely Claude Models on Google Cloud (Anthropic managed), Claude Models on Google Cloud (Google managed), Microsoft Foundry (hosted on Anthropic) and Microsoft Foundry (hosted on Azure):

- Claude Opus 5.5, Claude Opus 5 and Claude Opus 4.8
- Claude Sonnet 5.6, Claude Sonnet 5.5 and Claude Sonnet 5
- Claude Haiku 5.5

An application that runs Claude Opus 5.5, for example, can keep that model and use the compaction beta on any of the four. Models outside this group need a check against the specific offering, because Microsoft Foundry (hosted on Azure) lists only these seven.